# Reference card: names an async tools client needs, by SDK language

Async tools in Claude Managed Agents (beta, header `managed-agents-2026-04-01`) let an agent keep working while its tool calls run. The fields involved are spelled differently across the SDKs.

| Name | Java, PHP | C#, Go |
| --- | --- | --- |
| `async_tools` | `asyncTools` | `AsyncTools` |
| `type` (inside `async_tools`) | `type` | `Type` |
| `stop_reason` | `stopReason` | `StopReason` |
| `stop_details` | `stopDetails` | `StopDetails` |

## What each name is for

**`async_tools`** appears on the session response. Code that takes over a session created elsewhere reads it to select how to answer tool calls. In Python, a session with the feature turned on prints `enabled` here:

```python
print(session.async_tools.type)  # enabled
```

**`type`** may hold a value that your code has never seen, and the `async_tools` object may carry a field that your code doesn't know. Parse the object so that neither case causes a failure.

**`stop_reason` and `stop_details`** work together. A client that detects refusals or failed turns from `stop_reason` alone needs two more inputs in a session with async tools: `stop_details` on idle events, and `session.error` events.

## The concurrency option

Clients that serve calls with `EnvironmentWorker` or the session tool runner have one more name to learn. The option for how many calls run at the same time is `max_concurrent_calls`, written `maxConcurrentCalls` in TypeScript and `MaxConcurrentCalls` in Go. Both helpers must be updated to their latest version before they are used with async tools.